**How access is layered in Claude Tag**

Claude Tag is Claude working in a team's Slack channels with its own accounts in the team's tools. It is available on Team and Enterprise plans. What it can reach is packaged into *access bundles*, which are named sets of connections, repository grants, domains, plugins, and instructions. A connection is one of Claude Tag's own sign-ins to a tool. Each bundle attaches to a *scope*, and there are three:

1. The Slack page, the organization-wide root that every channel gets.
2. A workspace, which covers everything Claude Tag does in that paired workspace.
3. A single channel.

Inheritance runs downward. A channel sees the union of the scopes above it plus its own, and a narrower scope can only add. This sets a limit on what removal achieves: when an admin detaches a channel's bundle, only that channel's additions go away, and the bundles on the workspace and the Slack page still apply in the channel.

Two rules settle what happens when scopes overlap, and they work differently.

Custom instructions accumulate. They are concatenated top-down, with the Slack page's text first, the workspace's second, and the channel's last, so a channel's instructions add to what is set above.

Credentials do not accumulate. If two scopes hold a credential for the same host, the narrowest one supplies it: channel beats workspace, and workspace beats the Slack page. There is no fallback. When the winning credential returns a 401 or 403, Claude Tag does not quietly retry with the credential from the next scope up.